**Intermittent bug: our Claude Managed Agents integration sometimes saves half an answer, with nothing in the error logs. Python SDK, one pass over the event stream. Ideas?**

The single pass is a likely cause. A Managed Agents event stream, delivered as server-sent events (SSE), can stop early in two ways. It can fail outright, or it can close with no error while the turn is still running. In the second case `for event in stream:` simply finishes, and your code mistakes a partial turn for a whole one.

Record whether you have read the status event that ends the turn: `session.status_terminated`, or `session.status_idle` with an `event.stop_reason.type` other than `"requires_action"`. Until you have, open `client.beta.sessions.events.stream(session_id=session.id)` again, whether the previous stream raised an error or ended quietly.